**`data/` by certificate option**

`data/` holds different secrets depending on how a Docker Compose deployment of a Claude Enterprise MCP tunnel gets its certificates. CA stands for certificate authority.

| Option | TLS key | Connect token | CA key |
| --- | --- | --- | --- |
| Setup token | Yes | Yes | Yes |
| Your own CA | Yes | Yes | Yes |
| Your own server certificate | Yes | Yes | No |

Protect the directory with your file-permission and encryption-at-rest controls, and treat access to Docker as root access.